Before his team adopts any integration, Daniel, a platform lead at an online bookshop, writes a short internal note recording exactly which operations it exposes. An analyst has asked to connect Claude to the company's analytical data on Google Cloud, and Daniel needs the precise tool names for his note.

The Google Cloud BigQuery connector, listed in the Claude marketplace at claude.com/marketplace/plugins/bigquery-connector, provides five tools:

```
list_dataset_ids
get_dataset_info
list_table_ids
get_table_info
execute_sql
```

Two of the names refer to datasets (`list_dataset_ids` and `get_dataset_info`), two refer to tables (`list_table_ids` and `get_table_info`), and one refers to SQL (`execute_sql`). In each pair, one name begins with `list` and ends in `ids`, and the other begins with `get` and ends in `info`. Daniel copies all five into his note as written. The listing presents the connector as a way to integrate analytical data into agent workflows by connecting agents with BigQuery.